A property-management company wrote a small script that reads the MCP servers declared on its maintenance agent and copies their hostnames into the sandbox's network allowlist. The developer would like to delete that script.

One flag in Claude Managed Agents (beta) replaces it. On a cloud environment with `limited` networking, `allow_mcp_servers` permits outbound access to the MCP server endpoints configured on the agent, on top of whatever `allowed_hosts` lists. It is `false` unless set. In Python:

```python
environment = client.beta.environments.create(
    name="maintenance-agent",
    config={
        "type": "cloud",
        "networking": {
            "type": "limited",
            "allowed_hosts": ["api.example.com"],
            "allow_mcp_servers": True,
        },
    },
)
```

The spelling varies by SDK: `allowMcpServers` in Java, `allowMCPServers` in PHP, `AllowMcpServers` in C# and `AllowMCPServers` in Go. The flag opens no extra hosts for the `web_search` and `web_fetch` tools.